**Do I set `anthropic-version` myself when calling the Claude Enterprise Spend Limits API?**

Only when you build the request by hand. A cURL call needs two headers: `x-api-key`, which holds your Enterprise Admin API key, and `anthropic-version`. The SDK and the `ant` CLI add `anthropic-version` automatically. Anthropic's SDK and CLI examples for this API take the Admin API key from the `ANTHROPIC_API_KEY` environment variable, which is why this Python snippet sets neither a header nor a key:

```python
client = anthropic.Anthropic()

effective_limits = client.beta.organization.spend_limits.effective.list(limit=20)
```

Make sure the variable holds the Enterprise Admin API key, with `read:spend_limits` for a read like this one.